**New memory store or in-place update: choosing a dream's output in Java**

A dream takes a memory store as input, and the developer creating it can decide whether that input store is updated in place or a new memory store is created instead. The Anthropic Java SDK gained this choice on 2026-08-13, in release 2.54.0. It is made at dream creation through `output_behavior`.